A platform engineer at an insurance company blocks a few of Claude's built-in tools for certain teams. She wonders whether those tools come back for a while when a laptop opens Claude Desktop before the configuration server replies.

Her company sends settings from a bootstrap server, an HTTPS endpoint that returns per-user JSON. Claude Desktop keeps a small record of the last response it applied and uses it at launch until a new response is applied. That record can hold the tools and rules that `disabledBuiltinTools` blocks. The app uses the saved list only when the device's own configuration doesn't set `disabledBuiltinTools`.

The record can also hold `skipWebFetchPreflight` set to `true`, and some restrictions from a response that is still waiting for a restart.

Signing out deletes the record. If she needs the block in place before any response, she sets `disabledBuiltinTools` in the device's configuration too.